Anyone at the made-up Acme Corporation who wants an exception to the brand rules has to send the brand team a request with a business justification. Some allowances are already written in for Marketing, namely the full secondary color palette and approved imagery, with social-media-specific guidelines to follow when applicable. Both the exception route and the Marketing allowances are part of the sample REFERENCE.md in the applying-brand-guidelines custom skill, in Anthropic's claude-cookbooks GitHub repository.